Classes 1–5 and 8 are the ones counted in the numbered data-problems table, and that count is stored with each day's history in the claude-for-manufacturing plugin from Anthropic's claude-plugins-official repository. The history row is the pulse day record, written by `morning-plant-pulse` once per site per production day and read back by later runs. The number must be present on every record and is an integer; the field that carries it is `data_problems_count`.